A founder building expense software has two calls booked this week, one with a finance manager and one with a CFO, and she wonders whether to reuse the same list of questions. The Idea stage chapter of Anthropic's guide "The Founder's Playbook: Building an AI-Native Startup" addresses this case. When a startup hypothesis involves more than one persona, meaning more than one type of person affected by the problem, the guide says Claude can design a different interview question set for each. Its own example is her situation: a finance manager and a CFO have different relationships to the same problem, and a single interview framework will flatten that distinction. She can describe both personas to Claude and ask for a separate question set for each conversation.